**Q: I thought each matcher in a Claude Code plugin had to use either a script hook or a prompt hook, never both. Is that so?**

No, they can be combined. The plugin-dev hook migration guide calls this the hybrid approach and uses it for multi-stage validation, with both types in the same `"hooks"` array:

```json
{
  "PreToolUse": [
    {
      "matcher": "Bash",
      "hooks": [
        {
          "type": "command",
          "command": "bash ${CLAUDE_PLUGIN_ROOT}/scripts/quick-check.sh",
          "timeout": 5
        },
        {
          "type": "prompt",
          "prompt": "Deep analysis of bash command: $TOOL_INPUT",
          "timeout": 15
        }
      ]
    }
  ]
}
```

Under this `PreToolUse` `"Bash"` matcher, the command hook runs `quick-check.sh` with a timeout of 5 and does the fast deterministic checks. The prompt hook, which an LLM evaluates, has a timeout of 15 and handles the complex reasoning.